**Runbook: Terraform state operations on an EFS bucket**

This runbook covers directory and state work on the Terraform setup for an Enterprise Frontier Safeguards (EFS) customer-held Amazon S3 bucket.

**Before any operation.** Work with Terraform 1.5 or later and AWS provider 5.x or 6.x (`>= 5.0, <= 6.75.0`, testing first if you are outside that range). Use credentials for the account that owns the bucket. Each bucket has its own directory containing only the setup file, applied unmodified. Read the plan every time.

**Bringing the file into an existing directory.** Do not apply it where an older setup file was applied. Inspect the role names in the Terraform outputs. Names without the 20-character digest, such as `anthropic-efs-ingest`, mean the apply would delete those roles and sever Anthropic's access. Leave the roles alone and contact Anthropic.

**A plan refused over `prevent_destroy`.** The KMS key, the bucket, the bucket's settings and its policy all carry this flag, so any plan that deletes or replaces them is rejected, including a plain `terraform destroy`. The protection lasts only while the blocks remain in the file. Removing a block causes the next apply to destroy that resource.

**Keeping the resources but ending Terraform's management.** Run `terraform state rm` on each one first.

**Revoking Anthropic's access.** Read "Stop using your bucket" in Anthropic's documentation, then target only the seven roles and their policies:

```bash
AWS_REGION=us-east-1 terraform destroy "-target=aws_iam_role.anthropic" \
  "-target=aws_iam_role.transcripts_and_review" \
  -var "bucket_name=<bucket name>" -var "organization_id=<organization id>" \
  -var "region=us-east-1"
```

Substitute the region you applied in, and include `user_profile_id` if you used it. Warnings about `-target` are expected. The bucket, key and lifecycle rules survive, so transcripts and review files keep expiring, while retained data remains until you delete it. Applying again with identical values brings the roles back.